# Design note: action buttons for an internal Managed Agents console

Our internal console, written in TypeScript, shows Claude Managed Agents (beta) resources and lets operators act on them. Each button must map to one real SDK method under `client.beta`. This note fixes the mapping for three screens.

**Deployments screen.** The toolbar gets six actions, matching `deployments.create`, `update`, `pause`, `unpause`, `archive` and `run`. The runs of a deployment are a separate resource, so the run history panel does not call `deployments`. It calls `client.beta.deploymentRuns.list` for the table and `client.beta.deploymentRuns.retrieve` for the detail view. Those two methods are all the resource offers, so the panel is read-only.

The spelling matters here. Python and TypeScript share method names across Managed Agents, and our Python colleagues' snippets normally carry over unchanged. Their `deployment_runs.*` has to be rewritten as `deploymentRuns.*` in the console.

**Vault screen.** Credentials are nested under vaults, at `client.beta.vaults.credentials`, so they appear as a tab inside a vault's page. Vault rows and credential rows can share one menu component, because both resources have `create`, `retrieve`, `update`, `list`, `delete` and `archive`. Credential rows show one extra item, wired to `mcp_oauth_validate`, which vaults do not have.

**Session screen, resources tab.** The primary button is labeled "Add" and calls `client.beta.sessions.resources.add`. The label follows the method name, since this resource has no `create`. Rows offer view, edit and remove through `retrieve`, `update` and `delete`, and the tab is filled by `list`. The shared menu from the vault screen can't be reused as is: session resources have no `archive`, so that item must be hidden.